An IT administrator at a game studio runs Claude Desktop as a third-party (3P) deployment. Developers keep unrelated projects and personal scripts all over their laptops, and she wants Claude's coding sessions to read only the project at hand. So far she has relied on asking people to be careful.

The setting for this is `blockReadsOutsideWorkingDirectories`, added for 3P deployments in Claude Desktop v1.46388.1 on 2026-09-04. It restricts Code sessions to reading files inside the session folder and the folders in `allowedWorkspaceFolders`. File tools refuse reads elsewhere, and sandboxed shell commands lose access to the home directory.

That last effect deserves a check before rollout. A build script that runs as a sandboxed shell command and depends on the home directory would lose that access, so she should review what her developers' sessions need to read.